`unexpected tool_use_id` names an error that the Claude Messages API can return when a conversation with async tools (slow tools that run in the background and report later) is sent again. One path to it starts with a tool error that ends the application's loop. Claude's response is lost, and so are the late results that the loop was about to send. The calls that those results belong to remain `running`, and the resend can then fail. Answering a broken tool call with a `failed` result, without ending the loop, avoids this path.